A data engineering lead keeps discovering broken nightly jobs and forgotten on/off switches in the code long after they went wrong. None of these problems justify waking someone, but they pile up.

Carvana, the online car retailer, handles this kind of work on a schedule. According to Anthropic's case study, Carvana runs hourly Claude Tag checks that catch failing pipelines and stale feature flags and start the fixes. Claude Tag is Anthropic's agent that works in Slack. Some Carvana teams schedule it to check pipelines and feature flags every hour, identify problems, and initiate the appropriate follow-up, since not every issue needs to interrupt an engineer in real time. Alex Devkar, Carvana's SVP of Engineering and Analytics, said the approach costs less than continuous monitoring while helping engineers stay focused on higher-priority work.